`choose-what-to-build`, one of the skills in the SuperMe plugin for Claude, is meant for when the user is prioritizing features or a roadmap. The skill's description in the Claude marketplace says casual questions count too, and it gives these examples: "what should we build next", "40 feature requests, how do I prioritize" and "customer wants a custom feature, build it".